A `totalExpenses` value of zero in a QuickBooks profit and loss summary can appear alongside real expense rows, which makes that summary an unreliable place to read expenses or margin. The safer method is to add up the rows themselves or total `monthlyBreakdown`. Anthropic's Small Business plugin records this as Trap 2 in its `shared/quickbooks-report-traps.md` file, and the marketing-monday growth brief skill points Claude to it in its list of what not to do.